**I concluded that a workspace-pinned role on Claude Platform on AWS has zero influence over encryption and telemetry, since those are account-level things. Correct?**

Not quite. With `aws-external-anthropic:*` allowed on a single workspace ARN, the encryption key actions and the account-scoped telemetry destination actions are indeed filtered out. Two abilities remain, and both affect only the role's own workspace.

First, `UpdateWorkspace` still applies, and through it the role can attach an encryption key to its workspace, provided that the key is already registered. Second, when the role has the ID of a telemetry destination, it can add its workspace to that destination or take the workspace off it. Count both when you write down what such a role is able to change.